An infrastructure engineer at an e-learning company prefers scripts to clicking through dashboards. She is automating the storage and workspace setup that lets the company pass Anthropic's safeguards on to client schools, and she intends to reuse the credential set aside for onboarding calls.

That is the wrong credential. When a company prepares to offer Enterprise Frontier Safeguards (EFS) on Claude Platform through the Admin API, connecting the bucket (step 3) and creating the workspace with EFS on (step 4) follow the Admin API steps for customer-owned storage. Those requests take a credential obtained as described under "Authenticate your requests", which differs from the one used for onboarding calls. Her script should use the former for the bucket and workspace requests, working in the organization that carries the schools' traffic.